An engineering manager at a market research company wants a chart of how many tokens each report-drafting run uses. His agent runs on Claude Managed Agents, and he worries that adding up nested trace steps will count tokens twice.

The Claude API's OpenTelemetry spans (beta, Claude API only, delivered to a telemetry destination registered in the Console) are arranged to avoid that. Each model call inside a turn gets an `anthropic.model_request` span holding the `gen_ai.usage.*` attributes. The enclosing `anthropic.session.turn` spans carry no usage attributes, so a sum over the trace never double counts.

He selects one session by `anthropic.session.id`, sums usage over its `anthropic.model_request` spans, and adds `anthropic.session.outcome_evaluation` spans if the session uses outcomes. The total suits a chart but not billing: delivery is at least once, and a disabled destination or unsampled trace drops spans. The Usage and Cost API is the tool for accounting.